**Code review: blocking remote downloads in a Claude Desktop bootstrap setup**

The change under review aims to stop Claude Desktop users from downloading files from SSH hosts and WSL Code sessions. It adds `remoteFileDownloads` set to `none` in a new, separate device profile and submits this fragment for the bootstrap server's response:

```json
{
  "remoteFileDownloads": "nnoe"
}
```

**Comment 1: placement.** A bootstrap response carries this key inside the `codeSurface` object. At the top level it is in the wrong spot.

**Comment 2: spelling.** `nnoe` is a typo. Claude Desktop would read a mistyped value as `none`, which happens to match the intent here, but the habit is risky. The same kind of typo in a Windows machine policy (`HKLM`) makes the app refuse WSL sessions, even with `disableWslSessions` set to `false` in machine policy. Letter case doesn't matter, so `None` is fine.

The corrected fragment:

```json
{
  "codeSurface": {
    "remoteFileDownloads": "none"
  }
}
```

**Comment 3: which profile.** These devices already have a profile that holds the bootstrap keys. The key belongs in that existing profile, so drop the new one.

**Comment 4: keep both values.** Once the key shares a profile with bootstrap keys, the profile no longer consists only of app-behavior keys, and the bootstrap response has to repeat the value. If a later edit removes it from the response, the server's omission overrides the profile and the key counts as unset, which on a bootstrap-configured device means `limited`. The same rule applies to the Enterprise Admin Console on devices that use it.